The FACT CHECK REPORT template of the `/fact-check` command in Anthropic's claude-agent-sdk-demos research agent has four sections beneath its header. They hold, in order, a short summary of the finding, a breakdown by component, the primary sources used, and any context needed for full understanding:

```
SUMMARY:
[1-2 sentence summary of finding]

DETAILED ANALYSIS:
[Component-by-component breakdown]

KEY SOURCES:
[List of primary sources used]

IMPORTANT CONTEXT:
[Any context needed to fully understand]
```